HR staff who want ready-made skills in Claude Cowork can add several at once through a single plugin. The coverage runs from recruiting and onboarding through performance reviews, comp analysis, and org health reporting, for a total of 9 skills. That set ships as the Human Resources plugin, which may not be available yet in organizations where an admin manages plugins.